Diego maintains an internal HTTP client at a travel startup, and it only forwards headers that are on an allowlist. He is adding a call that disables a workload identity federation rule for a workspace and needs to decide which Anthropic headers to let through.

The call is the Claude API's beta Remove Federation Rule Workspace endpoint, `DELETE /v1/organizations/federation_rules/{federation_rule_id}/workspaces/{workspace_id}`. It accepts two optional headers. `anthropic-version` is a string, sent for example as:

```
anthropic-version: 2026-10-21
```

`anthropic-beta` is an array of AnthropicBeta values. Diego allows both headers and marks neither as mandatory in his client.

Authentication is a separate matter and is required. The request must carry an OAuth access token with the `org:admin` scope in the `Authorization: Bearer` header, and an Admin API key is not accepted.